**Getting the skill ID that a Claude request needs**

Before a message request can use a custom skill, the skill's folder has to be uploaded, because the request points to the skill through the `skill_id` that the upload yields. In the Claude Cookbook notebook "Building custom Skills for Claude", published October 15, 2025, the upload also reports `latest_version_id`, or an `error` when `success` is false. The function that does this is `create_skill`, a Python helper the notebook supplies itself rather than part of the Anthropic SDK.

```python
# client: Anthropic client; skill_path: Path to the skill folder
result = create_skill(client, str(skill_path), "Financial Modeling Suite")
if result["success"]:
    print(result["skill_id"], result["latest_version_id"])
else:
    print(f"Upload failed: {result['error']}")
```